The write and delete endpoints for spend limits, `POST /v1/organizations/spend_limits` and `DELETE /v1/organizations/spend_limits/{spend_limit_id}`, operate on per-user limits alone. The `POST` takes no `scope.type` other than `"user"`. The `DELETE` cannot remove a seat-tier, group, or organization-level row. Those broader defaults, which members inherit when they have no override, are configured in claude.ai settings. Both endpoints are part of the Spend Limits API for Claude Enterprise organizations and require an Enterprise Admin API key with the `write:spend_limits` scope.